Three outcomes of waiting on an OpenShell proposal leave the agent without an approval. A non-2xx response is reported to the user, and the blocked action stays unretried until approved. A timeout, shown as `pending` with `timed_out: true`, leads to another `/wait` call. A rejection leads to a revised proposal that answers whatever `rejection_reason` or `validation_result` contains, or, when neither has content, to a materially different draft or a question to the user. The OpenShell Policy Advisor guide from NVIDIA, v0.1.2, prescribes this handling.